**Doesn't one wildcard cover all of S3 in a region?**

*I added `*.s3.us-west-2.amazonaws.com` to my Claude Tag AWS role connection and assumed that handles everything for S3 in that region. Right?*

Not quite. In the allowed hosts of a Claude Tag AWS role connection, a wildcard covers subdomains only. Your entry matches `example-reports.s3.us-west-2.amazonaws.com`, but it doesn't match the plain host `s3.us-west-2.amazonaws.com`. The AWS CLI and SDKs use both forms for S3, so every region needs two entries:

```text
s3.us-west-2.amazonaws.com
*.s3.us-west-2.amazonaws.com
```

Repeat that pair for each region Claude will use. The `us-east-1` region needs a third entry, `*.s3.amazonaws.com`, which is the older global S3 address that some tools still use there.